**`@Claude !restart` after adding a Claude Tag federated connection**

`@Claude !restart` is a message to send in a Claude Tag thread that was already running when an admin added a connection through **Federated agent access**, such as a gateway or AWS role:

```
@Claude !restart
```

It is needed because a running thread isn't told about a connection added after the thread started. The alternative within that same thread is to ask Claude for the service by name. For testing a newly added connection, start a new thread.